**Advice column: "Nobody at Anthropic is assigned to us"**

*"We have legacy zero data retention (Legacy ZDR), we call the Claude API directly for internal tools, and we have no account team. How do we get Claude Opus 5.6?"*

Anthropic sorts organizations into four cases for this model, and you follow the first one that fits. In order, they are: running a platform that offers Claude to your own customers, using Claude through a cloud provider, having an Anthropic account team, and having no account team. The first three begin with a question to the account team. You describe neither a platform nor a cloud provider, so the fourth case is yours: apply in the Verification Portal, unless you already qualify for Enterprise Frontier Safeguards.

Plan for both outcomes, because some applicants are turned down. Submitting the application changes nothing by itself, since your existing arrangement covers Claude Opus 5.6 only after Anthropic approves it.

If you want the model sooner, use it with 30-day retention in one workspace. Open `platform.claude.com/data-controls/retention`, pick the workspace from the dropdown, select **Standard data retention**, click **Save**, and accept the terms. All of that workspace's requests are then retained, whichever model they go to.

Think twice before picking the default workspace. People who sign in to certain apps with a Claude Console account, without choosing a workspace, have their requests land there, and those requests would be retained along with yours. Another workspace avoids that. Should the Console tell you that default workspace retention is managed at the organization level, another workspace is what you use anyway.

One warning applies if you have a Business Associate Agreement (BAA) that covers protected health information (PHI) only when you use ZDR: keep PHI out of any workspace with 30-day retention.